Claude Tag read-only mode exempts two Claude Tag Bundles from its attachment lock. People can attach, detach, and delete the on-call Bundle and a channel's own Bundle wherever these are attached. The on-call status itself is protected: turning a Bundle into the on-call Bundle by hand is refused, and so is turning it back into a normal one. The mode restricts manual changes in claude.ai and Slack for Claude Enterprise organizations, the only ones with the beta Claude Tag API.